A user who asks Claude for an animation and then wants to adjust it by hand can do so, because the output remains open to editing. Refining, previewing and exporting all take place by opening the file in Jitter, the motion design platform. According to its Claude marketplace listing, this holds for everything Claude makes through the Jitter connector, since each result is a Jitter file that is fully editable.